**Worked Example: Reading Another Participant's Video Frames with the Zoom Video SDK**

Suppose a Linux application written in C++ needs the raw video of a remote participant in a Zoom Video SDK session. The approach below follows the architecture guide in the Zoom plugin for Claude, part of Anthropic's knowledge-work-plugins repository.

The video helper is the wrong tool for this job. Helpers are feature objects that control the application's own streams and actions. Receiving data from someone else requires subscribing to that person's pipe or canvas.

A subscription needs a delegate, meaning a class whose callbacks the SDK invokes. For raw video and raw share data, the interface is `IZoomVideoSDKRawDataPipeDelegate`:

```cpp
class VideoDelegate : public IZoomVideoSDKRawDataPipeDelegate {
public:
    virtual void onRawDataFrameReceived(YUVRawDataI420* data) override {
        int width = data->GetStreamWidth();
        int height = data->GetStreamHeight();
        char* yBuffer = data->GetYBuffer();
        char* uBuffer = data->GetUBuffer();
        char* vBuffer = data->GetVBuffer();
    }

    virtual void onRawDataStatusChanged(RawDataStatus status) override {
        // Video on/off
    }
};
```

Frames arrive in YUV420 form through `onRawDataFrameReceived`, each as a pointer to a `YUVRawDataI420` object. Two getters, `GetStreamWidth()` and `GetStreamHeight()`, supply the dimensions. Three more, `GetYBuffer()`, `GetUBuffer()` and `GetVBuffer()`, return the Y, U and V buffers as `char*`. The second callback, `onRawDataStatusChanged`, receives a `RawDataStatus` value and signals that video has turned on or off.

With an instance of the class held in `videoDelegate`, the application subscribes to the participant's video pipe, using an `IZoomVideoSDKUser*` named `user` obtained from the `onUserJoin` callback:

```cpp
IZoomVideoSDKRawDataPipe* pipe = user->GetVideoPipe();
pipe->subscribe(ZoomVideoSDKResolution_720P, videoDelegate);
```

A remote screen share is handled the same way, with `GetSharePipe()` supplying the pipe.